**Questions and answers: vaults and references in the launch-your-agent examples bank**

These answers describe `examples-bank.md`, a reference file in Anthropic's launch-your-agent skill for Claude Code, which guides founders building on Claude Managed Agents.

*Which archetypes list a vault as a next step?*
Two do. A vault holds credentials for an agent. For "Engineering agent: issue → PR", the suggestion is GitHub MCP plus a vault. For "Assistant that remembers your users", it is one memory store plus one vault per end user.

*What does the engineering agent do before those additions?*
It takes an issue, fixes it, opens the PR, and recovers when CI or review pushes back, following the CMA_orchestrate_issue_to_pr and fix_failing_tests cookbooks. The bank also proposes triggering it from the founder's tracker and grounding it first on an unfamiliar repo (explore_unfamiliar_codebase).

*What does the remembering assistant do?*
It is a customer-facing helper, based on the CMA_remember_user_preferences cookbook, whose memory store accumulates each user's preferences across sessions. Using Dreams to consolidate is its other next direction.

*Where were env-var vault credentials announced?*
The bank points to the blog post "What's new in Claude Managed Agents", which announced them in June 2026 along with scheduled deployments.

*What is the smallest launch?*
According to the bank, the Quickstart is the minimal four-call launch. The Quickstart also mentions `/claude-api managed-agents-onboard`, a command used inside Claude Code.

*Can a community tutorial supply the API shapes?*
No. Substack and blog tutorials and a third-party onboarding repo exist, and the bank accepts them as colour. For API shapes, it tells Claude to always defer to the official docs and cookbooks.